A stop command that should halt all the work in a multiagent Claude Managed Agents session needs no thread target. This TypeScript call (beta SDK namespace) interrupts the primary thread and every other thread that has not been archived:

```ts
await client.beta.sessions.events.send(sessionId, {
  events: [{ type: 'user.interrupt' }],
});
```

That reach is too broad if the goal is to halt one thread and let the others continue. For that narrower case, pass `session_thread_id` to identify the single thread to stop.